**Running the MCP tunnel client's diagnostic on Docker Compose**

*Claude Enterprise MCP tunnel, Docker Compose, client never connects. What's the health check command? And what if the container is down?*

From the install's deployment directory, run the tunnel client's `doctor` command and fix the check that fails:

```bash
docker compose exec tunnel-client /tunnel-client doctor --config /etc/tunnel-client/config.yaml
```

On Docker Compose the config path is `/etc/tunnel-client/config.yaml`, which differs from the path that Helm installs use. When the container isn't running, go to its logs instead:

```bash
docker compose logs tunnel-client
```

Take the error printed there and look it up among the tunnel client errors to get its fix.